Listening for notifications and running `migrate` are the two database jobs of a self-hosted Claude Managed Agents server that a transaction-mode connection pooler can't carry. This matters when `store.database_url` points at such a pooler, since both jobs inherit that connection string by default. On `store.backend: postgres`, give them connection strings that avoid the transaction-mode pooler: `store.listen_database_url` for the single notification connection, and `store.migrate_database_url` for the `migrate` command.